Years of shared networking code sit under a utility company's meter-reading portal, so its C# developers reach the Claude API through their in-house HTTP wrapper instead of the Anthropic SDK. Their own spans look fine, but nothing ties the Claude API's spans to them.

Without the SDK, whether over raw HTTP or another client, the application connects the two by injecting the active span's trace context into the request headers. Trace context is the information that identifies the current trace and span. OpenTelemetry's `TraceContextPropagator` writes it onto the outgoing `request` before it is sent:

```csharp
new TraceContextPropagator().Inject(
    new PropagationContext(Activity.Current?.Context ?? default, Baggage.Current),
    request,
    (carrier, key, value) => carrier.Headers.Add(key, value));
```

`Activity.Current` is the active span, and the lambda adds each key and value as a header. `Activity` comes from `System.Diagnostics`, while `TraceContextPropagator` and `PropagationContext` come from `OpenTelemetry.Context.Propagation`.